**Keeping names off survey quotes in Claude Cowork**

A brief built from an employee engagement survey includes two or three supporting quotes per theme, and those quotes should appear with no names attached. When Claude Cowork does the analysis, spell that rule out in the prompt instead of leaving it implied. The suggested wording is one sentence at the end of the request: "Never attribute a quote to an individual."